**API base URL for self-hosted Claude Managed Agents sandboxes**

The self-hosted sandboxes for Claude Managed Agents, which run one isolated sandbox per session on a Kubernetes cluster, are not tied to a single API endpoint. They work against `https://api.anthropic.com`, and they work equally against a custom API base URL. The two deployments differ in exactly one place: the base URL value held in one Kubernetes Secret.